**Timeline: six requests in one Claude Fable 5.2 conversation**

A trip-planning agent talks to Claude Fable 5.2 through the Messages API and returns every thinking block. This model has preserved thinking: the Claude API checks that `system`, `tools`, and the messages before each block match what existed when the block was produced. This prefix check gives Claude Fable 5.2 requests a 400 error on failure unless `prefix_mismatch_behavior` says otherwise.

1. **Opening request.** Claude replies with thinking and text. There is nothing to check yet.
2. **History reloaded from a database.** The stored JSON comes back with keys in a new order and different whitespace. The request passes, because parsed values are compared and raw text isn't.
3. **Cache marker moved, deferred tool added.** The `cache_control` marker shifts to the newest message, and a tool with `defer_loading: true` joins the list. The request passes. Markers only indicate where to cache, and the tool is outside Claude's context while nothing refers to it. That allowance covers unreferenced tools only.
4. **System prompt edited.** The earlier thinking is now invalid, and the API returns a 400 error.
5. **Retry.** The agent sends beta header `thinking-binding-controls-2026-08-01` with `thinking.block_binding.prefix_mismatch_behavior` set to `"drop_block"`. The API discards the invalid blocks and the request succeeds. The agent pays nothing for those blocks, though dropping them can cost more.
6. **Next turn, setting forgotten.** The same blocks are sent under the edited prompt, and the 400 error returns. The blocks remain invalid while the edit stands, and request 5's value didn't persist.

Recovery means sending `"drop_block"` on that conversation's later requests as well.